**If I self-host Claude Managed Agents, does the model run inside my network too?**

Hosting the service doesn't mean hosting the model. Four things run inside your network: your applications, the server (`cma-server`), its database, and your workers, the programs that run the agent's shell and file tools. Whenever the agent needs the model, the server sends that call to the inference provider you configured.

The default provider is the Claude API. You can instead configure Amazon Bedrock, Claude Models on Google Cloud (Google managed), Microsoft Foundry, or your own model gateway. Model calls come from the server, and each one carries the conversation so far, including tool inputs and tool results.